**How a run's threads differ from other session threads**

Threads of a workflow run follow special rules in Claude Managed Agents (beta). The server creates them as the workflow, a program written by the agent, needs them. They are exempt from the session's child-thread limit. A client can't stop one by its thread ID. Archiving one isn't possible while its run is open, and the server archives a run's threads itself.